The fsi-strip-profile skill, found in the investment-banking plugin of Anthropic's anthropics/financial-services repository, sets formatting rules for the first page of a strip profile (company profile). The font is Arial unless the user or brand guidelines specify another. Quadrant titles use Title Case, so "Company Overview" is correct and "COMPANY OVERVIEW" is not. Bullets begin with bolded key terms. The background is white only, with no boxes, fills or shading, and all quadrants are to be equally sized and aligned.